**Bedrock Invoke API, Bedrock Mantle and Vertex AI compared for the commerce-agents SDK runtimes**

The Agent SDK runtimes in Anthropic's `commerce-agents` repository reach a cloud platform through environment variables read by the Claude Code CLI. AWS Bedrock offers two targets, the Invoke API and the Mantle endpoint, and GCP Vertex AI is a third.

| | Bedrock, Invoke API | Bedrock, Mantle | GCP Vertex AI |
|---|---|---|---|
| Required | `CLAUDE_CODE_USE_BEDROCK=1` | `CLAUDE_CODE_USE_MANTLE=1` | `CLAUDE_CODE_USE_VERTEX=1`, `ANTHROPIC_VERTEX_PROJECT_ID`, `CLOUD_ML_REGION` |
| Credentials | AWS standard chain | AWS standard chain | Application Default Credentials |
| Model ids | inference-profile ids | `anthropic.` ids | first-party ids, with `@` before a date |
| Optional | `ANTHROPIC_BEDROCK_BASE_URL` | `ANTHROPIC_BEDROCK_MANTLE_BASE_URL`, `CLAUDE_CODE_SKIP_MANTLE_AUTH` | `ANTHROPIC_VERTEX_BASE_URL` |

The two Bedrock targets share a credential chain but differ in their switch and in how models are named, so a move from one to the other changes both the variable and the model id. Mantle has one extra option: `CLAUDE_CODE_SKIP_MANTLE_AUTH` is set to `1` when a gateway signs the requests.

Vertex AI needs three variables where each Bedrock target needs one, because the project and region are required alongside the switch. Its ids are first-party ids in which a date follows an `@`, as in `claude-haiku-4-5@20251001`.

Each target has an optional base URL variable of its own. One further setting is not tied to a single target: when the platform needs its own id for the CLI's small-model calls, set `ANTHROPIC_DEFAULT_HAIKU_MODEL`. All of these variables are part of Claude Code, and the repository's deployment guide names the Claude Code documentation as the reference for them.